**Q: Can I drop the Claude Desktop offline `.deb` into the general internal apt repo that all our Ubuntu machines use? Some of them run the regular Claude Desktop package and should stay that way.**

No, put the offline package in an apt repository of its own. Any device that has the standard package and can reach the repository holding the offline package gets switched over: `apt` replaces the standard Claude Desktop package with an offline version that is the same or newer.

In a shared repository, the machines you wanted to keep on the standard package would therefore end up on the offline one. Add the separate repository only to the apt sources of the devices that should run the offline package.